To get a one-hour lifetime for a cached prompt when calling the Claude API from the Anthropic Ruby SDK, extend the cache marker with a time-to-live value. The complete setting is `cache_control: { type: "ephemeral", ttl: "1h" }`. The request below applies it to the last block of the system prompt, which Ruby code passes as `system_:`.

```ruby
client.messages.create(
  model: :"claude-opus-5-6",
  max_tokens: 16000,
  system_: [
    { type: "text", text: long_system_prompt, cache_control: { type: "ephemeral", ttl: "1h" } }
  ],
  messages: [{ role: "user", content: "Summarize the key points" }]
)
```